**Q: Testing from my laptop against Claude Models on Google Cloud (Anthropic managed). What's the gcloud one-liner for the role, and how do I tell which project I'm pointed at?**

Check the project that gcloud is using first:

```bash
gcloud config get-value project
```

Then grant `roles/claude.user`, the role that allows sending messages, to your Google account on the project:

```bash
gcloud projects add-iam-policy-binding my-project-id \
  --member="user:you@example.com" \
  --role="roles/claude.user"
```

Substitute your project ID for `my-project-id` and your Google account's email address for `you@example.com`. Running the second command requires permission to change the project's IAM policy. The role is one prerequisite among several: your account also needs Application Default Credentials, and the project needs an active subscription and a completed Anthropic organization setup.